`get_competitors_from_identifiers` is the tool that the S&P Global funding-digest skill uses to grow a sector's company list beyond its initial seeds. Only seeds that resolved and are operating go into the call:

```
get_competitors_from_identifiers(identifiers=[resolved_seeds], competitor_source="all")
```

The competitors that come back are validated with `get_info_from_identifiers` and filtered so that their `simple_industry` matches the target sector. Unresolved names and subsidiaries are dropped from the list.